**Q: Our network policy blocks loopback redirects and Entra blocks device codes. Is there any sign-in left for Claude Desktop on 3P?**

Yes, use the OS identity broker on Windows or macOS. This is the operating system's own Microsoft Entra sign-in component, which shows a native account picker and issues the token without opening a browser. It needs no `localhost` or `127.0.0.1` loopback redirect on the device, so a network rule against those doesn't get in the way. Conditional Access policies that block the device-code authentication flow don't affect it either.

You enable it per feature, for example by setting `inferenceGatewayOidcAuthFlow` to `broker` for an LLM gateway whose identity provider is Entra ID. The optional browser fallback does rely on `http://127.0.0.1/callback`.